**Can I classify Claude API errors by name instead of by number?**

*My error handler is a pile of numeric status comparisons, and I keep forgetting what 529 means. I assumed the SDK exceptions only gave me a status code and a message. Is there anything more readable?*

Yes. In the Claude SDKs, every subclass of `APIStatusError` now exposes a `.type` property. `APIStatusError` is, in Python for example, the class that covers non-2xx HTTP responses. Its `.type` holds the API error type string, so a 529 appears as `"overloaded_error"` and a 429 as `"rate_limit_error"`. Comparing against these strings lets you classify errors by type name in place of HTTP status code. The spelling of the accessor varies: Java uses `.errorType()` and Go uses `.Type()`.